Final status is what a SEP, a proposal for the Model Context Protocol (MCP), reaches when its sponsor has verified all required artifacts. These include the specification changes, the reference implementation, and any required conformance tests. SDK implementations are not required. Being Final is one of two conditions for inclusion in an MCP specification release. The other is a merged pull request, and both must be met by the soft freeze date, 2.5 months before release, when the release scope is fixed.